A repository-synced plugin can become unavailable to members of a Claude Enterprise organization after a sync. This happens when the incoming version fails its scan and the plugin doesn't say that the earlier version is still available; if it does say so, members stay on the earlier version. Access returns once a version passes, receives a warning, or is allowed. The check behind this is skill and plugin security scanning.